**Looking up one external key config by its ID**

An administrator who already holds the ID of a CMEK external key config, for example `ekey_01SDCCSbTxrXDpWc1phhtcfK`, can fetch that record on its own from the Claude API. The lookup covers configs in the organization making the call, and each request brings back exactly one config. The operation for this job is Get External Key, a beta organization endpoint, called by placing the ID at the end of the path:

```
GET /v1/organizations/external_keys/ekey_01SDCCSbTxrXDpWc1phhtcfK
```